**We already have a commitment with Anthropic. I assume that buying Vercel would have to be entirely separate from it?**

It doesn't have to be. Vercel is available through the Claude Marketplace, and an organization with an existing Anthropic commitment can apply that commitment to the purchase there. The condition is that the commitment already exists, which is your situation. Vercel's page on the Claude Marketplace has a "Request to buy" option, and under "How to buy Vercel" it invites organizations to contact the team to find the right path for them.